**The `--name` and `--plugin-dir` flags in Claude Code 2.1.76**

`-n`, or `--name <name>` in long form, is a Claude Code CLI flag that sets a display name for the session at startup. It was added in version 2.1.76 (March 14, 2026). That version also updated `--plugin-dir` to accept only one path, in order to support subcommands, so several directories require repeating the flag.

```bash
claude --name my-session --plugin-dir ./plugin-a --plugin-dir ./plugin-b
```